A 90-day build plan came out of one working session in Houston, Anthropic's case study reports. The food bank there supports about 1,600 partner agencies spread over 18 counties, and the session compared its whole model of neighbor services with what a pantry software platform offers. The visiting team was from Mid-Ohio Food Collective, Ohio's largest food bank, and the platform they mapped against was their own, FreshTrak.